**The `action` field in an Inference hooks verdict**

`action` is the one required field in the JSON verdict that an AI security server returns for Inference hooks, a feature available only to Claude Enterprise organizations. The server is the HTTPS service that Anthropic calls with each governed request. A value of `"allow"` lets inference or the file proceed, and `"deny"` rejects it. Both verdicts are sent with HTTP 200.

```json
{
  "action": "allow"
}
```

```json
{
  "action": "deny",
  "deny_reason": "This prompt appears to contain customer payment card data, which your organization's policy does not allow.",
  "reference_id": "scan_01HXPT4R9V"
}
```